Claude Tag is Claude in your team's Slack channels, available on Team and Enterprise plans. Anyone in a channel can give it work, everyone in that channel sees and steers it, and it uses connections an admin set up for the channel. A Claude Code project (public beta on Pro, Max, Ultra, Team, and Enterprise plans) differs on these points: you give the project its work, and it uses your own GitHub access and connectors.